An IT administrator inherited some old Claude Code access policies that opened every GitHub repository, and she is narrowing them down. She wants to confirm which ones have been switched over.

Those policies are Claude Code agent proxy profiles, and each edit appears in the Compliance API feed (`GET /v1/compliance/activities`) as a `ccr_agent_proxy_profile_updated` activity. In each `github_access_changes` entry, `access_mode` states how repository access is granted after the change:

- "none": no access.
- "list": access is restricted to an explicit repository list.
- "all": a legacy value for policies created before per-repository grants were required. It can no longer be assigned.

`previous_access_mode` is present only when the access mode changed. A completed switch looks like this:

```json
{ "access_mode": "list", "previous_access_mode": "all" }
```

An entry without `previous_access_mode` kept the mode it already had.